**The `sha256` field on Claude for M365 skill entries**

`sha256` holds the SHA-256 of a skill file as 64 hexadecimal characters, and belongs on every `url` entry in the `skills` array that a bootstrap endpoint returns to Claude for M365 (the Claude Office add-ins on third-party platform deployments). With it, a pane that holds a copy of the file downloads it again only when the value changes. Without it, the pane fetches the file each time it loads the array, including each time a user opens a list of skills. A downloaded file that doesn't match is refused.